A head of search at an agency keeps finding that two strategists auditing similar websites hand in reports of very different depth. She wants the result to stop depending on who ran it.

Brainlabs had that problem: Anthropic's case study says its SEO audits used to vary in quality by strategist. The media agency built an SEO audit skill for Claude Cowork, refined across thousands of iterations by its SEO team and resting on a context layer drawn from over a decade of agency work. Global CEO Dan Gilbert said it "captures the full universe of what to look for and what good looks like," and added, "It doesn't rely on what any one strategist happens to remember on the day." Brainlabs' audit skills number in the dozens, each with its own context layer.